Compliance API session transcripts from Anthropic record conversation content: user prompts, assistant responses, and tool calls and results. They carry no token usage, cost, or latency data, and this holds for local sessions on users' machines and for remote sessions in the cloud alike. Token usage and cost are available through the Claude Enterprise Analytics API instead.